A risk officer at a law firm has two questions about the commercial-legal plugin in anthropics/claude-for-legal. Will opening a new client file reveal whether the firm already acts for the other side, and will closed files be purged on schedule? The matter-workspace skill, which manages per-matter folders, says that it does neither.

It runs no conflicts check. Conflicts are the job of the practitioner or the firm, and the intake interview only captures what the user declares, such as the client and counterparty names.

It doesn't enforce retention either. Running `/commercial-legal:matter-workspace close <slug>` archives the matter by moving it to `matters/_archived/<slug>/`; nothing is deleted, and the closed matter remains readable. Retention policy is out of the skill's scope, so the officer's firm has to handle both duties outside it.